**Finding which fields blocked a fallback credit**

When a request to Claude's beta Messages API (`POST /v1/messages`) carries a `fallback_credit_token` and the reprice fails with the reason `variant_fields_present`, the response tells you which fields to strip out so that a new attempt can redeem the token. That list is `remove_to_redeem`, found under `usage.fallback_credit.status` on the `not_applied` outcome. Other reasons, such as `expired` or `body_mismatch`, come without it. With `variant_fields_present` it always holds at least one entry and is never null. Only fields that you sent yourself are named, and only once the sealed variant hash has matched.